A 400 response to a seeded session create call in Claude Managed Agents (beta) has three causes worth checking. The list may hold a second `user.define_outcome` event, a `user.define_outcome` may lack its `rubric`, or the file-sourced `document` content blocks may exceed 100 when totaled across all events. An oversized request gets a different code: a body above 32 MB returns 413. These checks apply to create requests that use `initial_events`, the events sent at creation.